**Team conventions for Claude Managed Agents code in C#**

These rules apply to any code in our repository that calls Claude Managed Agents, which is in beta.

**Rule 1. Definitions live in files.** Describe each agent and environment in a version-controlled file and sync it with `ant apply`. This is the recommended approach, ahead of creating them through SDK calls.

**Rule 2. If code must create, it creates during setup.** An agent persists after creation, so it is created one time and referenced by ID from then on. The setup step saves the agent ID and the environment ID.

**Rule 3. No hand-written beta headers.** Call the methods under `client.Beta`. They attach the beta header themselves.

**Rule 4. Import the namespace of the resource.** The mapping is direct:

| Resource | Namespace |
|---|---|
| `client.Beta.Environments` | `Anthropic.Models.Beta.Environments` |
| `client.Beta.Agents` | `Anthropic.Models.Beta.Agents` |
| `client.Beta.Sessions` | `Anthropic.Models.Beta.Sessions` |
| `client.Beta.Vaults` | `Anthropic.Models.Beta.Vaults` |

When a type name is unknown, look it up in the SDK repository and don't guess.

**Rule 5. Networking starts limited.** An environment created in code begins with this shape:

```csharp
using Anthropic.Models.Beta.Environments;

var environment = await client.Beta.Environments.Create(new()
{
    Name = "my-dev-env",
    Config = new BetaCloudConfigParams { Networking = new BetaLimitedNetworkParams() },
});
```

Add `AllowedHosts`, `AllowPackageManagers` or `AllowMcpServers` only for a job that needs them, and name that need in the commit message.